Claude can synthesize information from multiple formats, including spreadsheets, images and style guides, into a single structured document. A contractor brief for a renovation is one example. The brief can contain the style breakdown, the selected materials with specs and sources, budget allocation by category, must-haves versus flexible items, and key questions about the contractor's experience with those materials. The user can send it out to get accurate bids.